**Where the date window comes from when there are no files**

Export files normally supply the date window for a consolidation. Without them, whether the folder is empty or missing, a window has to be chosen. An attended run gets it by asking the user one time. Chain 3, the unattended run triggered host-side, has nobody available, and uses the production-day range recorded in the `## Plant context` block. The connectors are then pulled for that window alone, with a statement that it was chosen and not inherited from a file. This connector-only path is part of data-consolidate in the Claude for Manufacturing plugin.